**Questions about calling the Claude API from inside a Managed Agents sandbox**

Claude Managed Agents (beta, header `managed-agents-2026-04-01`) runs each session in a sandbox, a fresh Linux container configured by an environment. With `limited` networking, `allowed_hosts` lists hosts that the sandbox can reach.

*Can a script in a `limited` cloud sandbox reach the Claude API?*

It can when `allowed_hosts` lets it reach `api.anthropic.com`:

```json
{
  "type": "limited",
  "allowed_hosts": ["api.anthropic.com"]
}
```

*Will every such call succeed once the host is listed?*

No. The API rejects some calls from limited sandboxes. Two things decide the outcome: what the call does, and which organization owns the key behind it. Fewer calls are rejected before December 14, 2026, so a call that works before that date is not proof that it will keep working.

*Should the agent be handed a Claude API key for this?*

No. An API key or access token for the Claude API should never be given to the agent, in any environment. Keeping the key in a vault does not make an exception.

*Does switching to `unrestricted` networking change the rule about keys?*

The rule holds in every networking mode, and `unrestricted` adds exposure. In that mode, anything in the sandbox can leave it: files, tool outputs, and whatever credentials or secrets were put there. The content the agent reads, such as webpages and API responses, can also carry instructions that alter its next step. This is called prompt injection.